`build-report.mjs` is the full report builder in the `/claude-api build-eval` workflow, and `build-report-lite.mjs` is its fallback. Either one runs under Node and takes the eval's flow directory as its argument:

```bash
R="<base directory>/shared/evals/report"
B="$R/build-report.mjs"; [ -f "$B" ] || B="$R/build-report-lite.mjs"
node "$B" .claude/hillclimb/<flow>/
```

The placeholder `<base directory>` stands for the "Base directory for this skill" value displayed when the claude-api skill loads. The `[ -f "$B" ]` test selects the lite builder only when the full one is absent.